**Path prefixes in a Claude Tag custom connector**

**Path prefixes** is a field of the Claude Tag custom connector form that restricts the credential to specific URL paths under the API's host. The field is optional, with one exception: it is required for `api.atlassian.com`. When the credential type is MCP Connector, the OAuth sign-in type, the form shows **Path prefixes** only if the provider that the admin picks doesn't fix its own hosts and paths.